**Getting 429s when I loop the telemetry destination test call on the Claude API. Why?**

You are probably testing the same destination too quickly. Tests of one telemetry destination should be 10 seconds apart, and a request to `POST /v1/organizations/telemetry_destinations/{destination_id}/test` that arrives sooner may be answered with status 429.

Add a wait of 10 seconds between calls for a given `destination_id`. Don't confuse a 429 on your own request with a failed test. A failed test comes back as HTTP 200 with `result.type` set to `failure` and the reason in `error`. Since each test sends its span once without retries, any repeat attempts come from your code, and they need that spacing.